# Review checklist: syntax rules and limits in `browser_toolset_20260801`

These checks apply to calls and configuration for the browser toolset of the Claude beta Messages API. Each item describes a mistake and the rule behind it.

**Confusing "+" with a space in `key`.** The `key` action presses a key or a chord, which is a key combined with modifiers. A plus sign builds the chord ("ctrl+a", "cmd+shift+p"), while spaces sequence separate presses ("Backspace Backspace Delete"). Supported common names include "Return", "Tab", "Escape" and "BackSpace".

**Expecting different names in `hold_key`.** This action shares its key names and "+" chord syntax with `key`. The difference is that it keeps the key or chord down for a duration before releasing it.

**Waiting too long.** The `duration` of a `wait` call is measured in seconds and must fall between 0 and 30, so 45 is out of range. An optional `tab_id` is accepted.

**Writing `return` in `javascript_exec`.** The code in the `text` field executes in the page context and can reach the DOM, `window` and page variables. The result is the value of the last expression, so the code states that expression and does not use `return`.

**Using a wrong configuration key.** `BetaBrowserToolsetConfigs` configures `browser_toolset_20260801` member by member, with one optional field per member tool. Each key is the name that the member's `tool_use` blocks carry, such as `hold_key` or `javascript_exec`. Unknown keys are rejected, since the field set is the full list of members for this toolset version.

**Adding keys that are not needed.** Every member is accepted as a key, but each field is optional. Defaults apply to any member whose key is absent.